**Deny entries beneath a kept root in Anthropic Sandbox Runtime (srt)**

`denyRead` and `denyWrite` entries that lie beneath a kept root are kept along with it in the alpha Windows implementation of Anthropic Sandbox Runtime (srt). A kept root is an `allowWrite` directory whose write grant survives from one session to the next. Later sessions can add further deny entries under that root, but they do not remove existing ones. A second rule covers permissions: a sandboxed program cannot change the permissions of files it creates under a kept root.